A data engineer runs a test suite through Claude Code, and it prints thousands of lines. The failure she cares about could be anywhere in that text, and she worries that part of it will be cut away before it can be read.

Claude Code 2.1.2 changed how big results are handled. Large bash command outputs are now saved to disk instead of truncated, allowing Claude to read the full content. The same release made a matching change for large tool outputs in general: they are persisted to disk instead of truncated, with full output access provided via file references. Before 2.1.2, such outputs were truncated. From that version on, her long test log is kept whole in a file, and the reference to that file gives access to all of it.